An automated dependency update at a vinyl-record marketplace raised the version of the Anthropic Python SDK. No application code changed, yet the job that checks the health of Claude's trace export can no longer find `delivery_health.last_success_at`.

The job calls the telemetry destination methods under `beta`. A telemetry destination is an OTLP endpoint that receives OpenTelemetry spans from the Claude API. SDK and CLI versions from the beta sent the header `anthropic-beta: telemetry-destinations-2026-08-11`, which keeps the beta's field names in responses. In upgraded versions, the methods under `beta` still exist but send no header, so they return only the new names.

Finish the migration: keep the upgrade, move the calls out of `beta` (in Python, to `client.organization.telemetry_destinations`), and read the new names. Here that means `delivery_health.traces.last_success_at`. The sibling fields `last_error` and `last_error_at` moved under `delivery_health.traces` too.